To learn which models handled fast mode traffic on each day from February 1 to February 8, 2026, a Claude Console organization can query the legacy Usage and Cost API on Claude Platform:

```bash
curl "https://api.anthropic.com/v1/organizations/usage_report/messages?\
starting_at=2026-02-01T00:00:00Z&\
ending_at=2026-02-08T00:00:00Z&\
speeds[]=fast&\
group_by[]=model&\
bucket_width=1d" \
  -H "anthropic-version: 2026-10-21" \
  -H "x-api-key: $ANTHROPIC_ADMIN_KEY"
```

The `speeds[]=fast` filter acts on the attribute that tells standard usage apart from fast mode usage, which the usage report calls the `speed` dimension.